The Claude for Government bootstrap address, the value of Claude Desktop's `bootstrapUrl` setting, is identical for every device and every user in an agency. It holds no credentials and no user information. For that reason an administrator can safely push a single configuration profile containing it to the entire fleet. Any request made to the address without a signed-in session is refused.